**What goes into a Claude Managed Agents session, and what comes out**

A session is the third step of the shortest working path in Claude Managed Agents, which runs agent -> environment -> session -> stream. Agents, sessions and environments are three of the product's four building blocks, and vaults are the fourth. Before any of them is created, first-run onboarding sets prerequisites as well as account and region requirements. Once those are met, much of the design work is deciding what reaches the session and what is read back from it.

**Inputs.** Files are uploaded, given mount paths and treated as session resources. Source code has its own resource, `github_repository`, which can mount more than one repository and supports token rotation. Credentials for MCP servers also arrive at this stage. The server itself is declared on the agent, but a vault injects its credentials at the session. A vault is created, has credentials added or rotated, supports OAuth refresh, and can be archived.

**Memory.** Memory is a separate resource with its own shape, scoping and lifecycle. When the sandbox is self-hosted, memory stores bring three more names into play: `ANTHROPIC_WORK_SECRET`, `memory_sync_interval` and `memory_sync_deletions`.

**Outputs.** Session outputs can be listed and downloaded. The event stream is the other thing that a client reads back, and it carries multiple event types. A client that consumes it has to account for stream-first ordering and for reconnecting and deduplicating, and steering patterns belong to the same feature. Logging, tracing and usage telemetry are exposed through observability, which is a separate topic from events and streaming.